**Laptop vs. automated tests: same Claude API auth for both?**

*Two places call the Claude API for us: my terminal, where I poke at it with `curl`, and a nightly job on our continuous integration server. One method for both would be tidy. Possible?*

Each place has its own method. At your terminal, `curl` or any other HTTP client can use the credentials that `ant auth login` created with the `ant` CLI. You print the access token with `ant auth print-credentials --access-token` and send it as a bearer token in the `Authorization` header.

The nightly job is the exception. For Claude API calls made in CI, the method to use is Workload Identity Federation, so set the job up with that and keep the `ant auth login` token for requests outside CI.